**Q: I work at a home insurer, and we send inspectors out to check whether homeowners have trimmed their trees for wildfire risk. Could Claude take over some of that?**

Claude's vision capabilities can automate this kind of fire risk assessment from satellite imagery, instead of an inspector visiting each property. The Claude Academy course on Claude with Google Cloud's Vertex AI presents exactly this application. The system sends Claude a satellite image of the property, and the analysis identifies three features: dense, close-packed trees near the residence, difficult access routes for emergency services, and branches overhanging the residence. The prompt matters a great deal. The course uses a detailed analysis framework ending in a rating from 1 to 4, rather than a simple request like "provide a fire risk score".